`allowed-tools` is a setting of a Claude Code skill that is used to pre-approve tools. A skill is guidance, written in a SKILL.md file, that Claude Code reads automatically when a request matches. The Claude Academy course "Introduction to agent skills" teaches `allowed-tools` together with how to write effective skill descriptions.